A marine biology lab asks its agent for two kinds of work: plotting reef survey data and maintaining the lab's outreach website. The graduate student in charge has been piling plotting libraries and web tooling into one ever-growing setup.

Claude Managed Agents lets the lab split this up. An environment is a reusable configuration template for containers in Anthropic's infrastructure, and different use cases can have different environments. The student creates one for data visualization and another for web development, each with its own package set. Every session requires an `environment_id`, so a plotting session names the first and a website session names the second.

One condition applies to either template: if it uses `limited` (deny-by-default) networking, `packages` needs `allow_package_managers: true`, or the request fails with a 400. Anthropic handles scaling and container lifecycle for both.